**Claude Dashboards**

Claude Dashboards is a feature that Anthropic announced as available in beta on October 8, 2026, in the Claude changelog. It was introduced in the same entry as Claude Motion, and the two were listed together as an Artifacts feature. The entry described Claude Dashboards as a way to ask Claude for a dashboard that stays current with one's data.

The data comes through a connection to a data platform. Anthropic gave five examples of such platforms: Amazon Redshift, BigQuery, ClickHouse, Databricks, and Snowflake. The feature is not confined to these platforms, because it also works with the other connectors that a user has, and Salesforce is the example that Anthropic named.

A dashboard begins with a question. The user phrases it in plain language, and Claude builds the dashboard in response. Claude's part continues after that first build: when the underlying data changes, Claude keeps the dashboard current. The illustration in the changelog showed a dashboard titled Store returns, marked "Updated now," with a bar chart of returns by store.

Every chart on a Claude Dashboards dashboard also displays the query behind it. A person who asked a question in everyday words can therefore look at any chart and read the query that the chart rests on, alongside the chart itself.